**I've used the Files API before, and now I want to filter `files.list` down to what one agent session produced. Anything extra to send?**

Yes, a header. In Claude Managed Agents (beta), you list a session's output files by calling `files.list` with `scope_id` set to the session's ID (`scope_id=session.id` in Python), and that parameter requires the `managed-agents-2026-04-01` header on the request.

It is easy to overlook, since the SDK sets that same beta header automatically on `client.beta.sessions.*` calls. `files.list` belongs to the Files API, so make sure the header is on that request as well. Do the listing once the session is idle. It covers what the agent wrote to `/mnt/session/outputs/`, a directory that self-hosted sandboxes don't have.